**We need to remove an old credential from a Bundle that answers every update with `bundle_attachment_not_supported`. Are we completely locked out by API?**

Not for that task. Deleting the Bundle's credentials still works through the Claude Tag API, which is in beta for Claude Enterprise organizations only.

The code, returned with status `400`, means that the Bundle has an attachment that this API doesn't support editing, such as the organization or a project. The API then refuses even a request that would change nothing. One form of the message reads:

```text
bundle_id: the bundle has an attachment this API doesn't support editing; its {plugins or credentials} are edited in claude.ai
```

Apart from deleting credentials, make your changes to that Bundle in claude.ai.